**Config-surface levers need a probe**

A config-surface lever is a setting validated server-side at create or call time, as opposed to prompt content: a model parameter, a tool config or `effort`, for instance. When a `/claude-api hillclimb` round changes one in a Claude-powered app, a single eval case runs first. It confirms that the lever is accepted and, where the response exposes it, echoed back. A loud validation error there is the cheap outcome. The expensive outcome is a runner that degrades the config error into retries or scored zeros and still runs the full set.